# Decision Guide: Is the Next Hill-Climbing Round Worth Running?

In hill-climbing, a Claude-powered app is edited and then re-scored on a fixed eval, and each round costs a full eval pass. Four questions decide whether the next pass should run as planned.

**Could the eval detect this change?**
The noise floor is the range within which score differences are indistinguishable from chance. If the best-case gain falls inside it, the choice to keep or revert will be mostly luck. A run of such small edits burns whole passes and teaches nothing, so do not spend the round on one.

**Does the patch express a single idea?**
If it rests on one hypothesis about why cases fail, proceed, however many places it touches. If it stacks unrelated edits, split them across rounds. A bundled gain cannot be credited to a part, and a bundled loss gives no hint about what to undo.

**Has this feature been stuck for three rounds?**
If so, more content is the wrong move for now. First ask whether the grader is at fault, whether the harness that runs the attempts is at fault, or whether the failure is structural.

**Where does spend stand, if cost is a guardrail?**
Recalculate the cumulative total every round from the `results.jsonl` files, including billed usage for failed attempts logged in `errors.jsonl`, and compare it with the budget ceiling.

| Situation | Action |
|---|---|
| The round stays under the ceiling | Run it |
| The round would exceed the ceiling | Ask the user first |
| At the limit, held-out test score clearly still climbing | Offer to continue instead of stopping silently |